One call sometimes needs different auto-resume behavior from the rest of an Anthropic Ruby SDK client. Switching it off for that call takes one param:

```ruby
client.beta.messages.create(
  model: "claude-sonnet-5-6",
  max_tokens: 1024,
  messages: [{role: :user, content: "Say hello there!"}],
  resumption: {type: :disabled}
)
```

For different limits, supply a second instance in `request_options: {middleware: [...]}`, and whichever was added last takes effect. An instance is limited by a cap per turn (`max_resumes`), a decision made on each occasion (`should_resume`), or the two together, and a turn that hits the limit comes back as it stands. These options belong to the beta `BetaAutoResumeMiddleware`.